Tessera AI is a product listed on the Claude Marketplace, among the agents and products, under the heading "AI Enterprise Transformation | Powered by Claude." Its listing presents it as one AI platform that maps a company's entire digital estate. The stated aim of that mapping is to de-risk end-to-end enterprise transformation, meaning large changes such as ERP and data migrations across a business's core systems.